**CS0104 and the two Messages namespaces of the Claude C# SDK**

CS0104 reports an ambiguous reference. In Claude API code it appears when one file imports `Anthropic.Models.Messages` together with `Anthropic.Models.Beta.Messages`. The beta namespace contains names with no `Beta` prefix, such as `MessageCreateParams`, and these clash with the non-beta names once both are in scope. The safest remedy is to keep only the beta import.

```csharp
// Leads to CS0104 on unprefixed names:
// using Anthropic.Models.Messages;
// using Anthropic.Models.Beta.Messages;

// Safest:
using Anthropic.Models.Beta.Messages;
```